**Scheduled deployments**

Scheduled deployments are a feature of Claude Managed Agents (beta) that run an agent on a recurring cron schedule. An agent here is the combination of a model, a system prompt, tools, MCP servers, and skills. A scheduled deployment suits work that repeats at set times, because the cron schedule determines when that agent runs.